An organization on a Claude Team or Enterprise plan, or a Claude Console organization, can stop forcing its members to log in through the company's Identity Provider (IdP) whenever it chooses. The change applies to every user: single sign-on (SSO) becomes one available login method instead of a mandatory one. To make it, an administrator opens the **Authentication** section of the **Organization and access** page and turns off **Require SSO for Claude** or **Require SSO for Console**.